**A leftover profile ID from another customer**

Apps serving many linked customers can end up sending one customer's credential alongside a profile ID left over from the previous request. The Claude API refuses this in the linked billing beta: the result is a `400 invalid_request_error` that has no error code, even when the named profile is one of your organization's own. The rule behind it is that a request authenticated with a customer's access token may name that customer's user profile and no other.